Broad regional support and narrow regional binding both hold on Claude Platform on AWS. All AWS commercial regions are supported, yet the resource you create from the AWS Console after finishing account setup is tied to just one of them. That resource is the workspace. To look up its ID, check the **Workspaces** area of either the AWS Console service page or the Claude Console.